Kepler is a plugin listed in the Claude marketplace. It connects a user's Kepler account to Claude for two kinds of work: sourced financial analysis and model building. Its listing describes the analysis as citation-backed answers on public company financials and says that model requests come back with downloadable Excel workbooks. The listing's one-line summary reads "Connect your Kepler account for sourced financial analysis and model building."